The output template of the `handbook-updates` skill, in Anthropic's employment-legal plugin, has five parts: the change diff, a cross-reference impact table, a state supplement impact table, a promise check and a ready-to-publish checklist. The two tables look like this:

```markdown
| Section | References changed section | Still accurate? | Fix needed |
|---|---|---|---|
| [name] | [how] | ✅/⚠️ | [what] |

| State | Current supplement | After change | Action |
|---|---|---|---|
| [state] | [what it says] | [still valid / obsolete / needs update] | [none / update / new supplement needed] |
```